**Code review: an ownership check that Amazon Bedrock cannot perform**

This pull request targets a Python service that calls Claude on Amazon Bedrock with an earlier SDK version on `bedrock-runtime`, so it adds `user_profile_id` to the request body through `extra_body`. A user profile is the record created for an end customer, and its ID attributes requests to that customer. The helper `send_probe` is the team's own wrapper, which makes one small request and reports whether it succeeded.

```python
def belongs_to_us(candidate_id):
    return send_probe(extra_body={"user_profile_id": candidate_id})

if belongs_to_us(incoming_id):
    accepted_ids.add(incoming_id)
```

**Comment 1, blocking.** The function name promises more than the probe can show. Bedrock answers a malformed ID with a `400` on the requests that can carry a user profile ID, so the probe can catch a badly formed value. A success, however, is no confirmation that the ID matches one of our user profiles, so `accepted_ids` could fill with values we never issued.

**Comment 2.** The description assumes that every platform verifies the ID each time. Validation differs among the cloud platforms that offer Claude, and only some of them check the ID on every request. Claude Models on Google Cloud (Google managed) shares Bedrock's gap, so porting this probe there would not help.

**Requested change.** Replace the probe with a lookup against the IDs we stored when we created each user profile:

```python
def belongs_to_us(candidate_id):
    return candidate_id in created_profile_ids
```

**Comment 3.** The deployment list includes a staging AWS account that nobody has linked to the Anthropic organization that creates our user profiles. On Bedrock and the Google-managed platform, IDs should be sent only for profiles we created and only from accounts and projects we linked. Link staging first, or stop it from sending IDs.